A Claude Code mod, code belonging to a plugin, may need a value that outlives compaction, returns when the session is resumed or forked, and tracks a rewind of the conversation. Claude Code 2.1.333 covers all of these with one option on the mod's `$.state.set` call, written `lasts: "transcript"`.

```
$.state.set
lasts: "transcript"
```